**MCP credentials and host-side custom tools as the self-hosted route to secrets**

MCP credentials and a host-side custom tool are the two ways to let a self-hosted Claude Managed Agents (beta) session act with a secret. They stand in for vault `environment_variable` credentials, which `self_hosted` environments do not yet support. In a `cloud` environment those credentials work because Anthropic manages egress, the sandbox's outbound traffic, and substitutes the secret there. With a sandbox on your infrastructure the egress is yours, leaving Anthropic no place to make the substitution.